To see which threads exist inside a single Managed Agents session on Amazon Bedrock, send a GET request to that session's `threads` path. The operation that does this is called List Session Threads, and it is part of the Claude API's Managed Agents API, which is in beta. Each call covers one session only, the one named in the URL. For the session `sesn_011CZkZAtmR3yMPDzynEDxu7`, the request line reads:

```
GET /anthropic/v1/sessions/sesn_011CZkZAtmR3yMPDzynEDxu7/threads
```

The general form of the path is `/anthropic/v1/sessions/{session_id}/threads`.